Enterprise data stays out of model training unless permission has been explicitly given. An organization considering customer-owned storage under the beta Enterprise Frontier Safeguards (EFS) offering may ask whether its data shapes the models it calls, and absent that permission it does not. This is Anthropic's position on training Claude models with enterprise data.